`model="claude-opus-5-6"` is the shorthand form of `model` on `client.beta.agents.create` in Managed Agents (beta): a bare model ID, which uses `standard` speed. The long form is a config object in which `id` holds the model ID and `speed`, `effort` and `inference_geo` may appear beside it. In Managed Agents, `speed: "fast"` is limited to Claude Opus 5.5 and Claude Opus 5 on specific platforms.

```python
model="claude-opus-5-6"
model={"id": "claude-opus-5-5", "speed": "fast"}
model={"id": "claude-opus-5-6", "effort": "high"}
model={"id": "claude-opus-5-6", "inference_geo": "us"}
```